# Two Builders of ARIA Compared

Idriss Benguezzou and Adam Hnaien built ARIA (Adaptive Runtime Intelligence), a multi-agent factory-maintenance system that took the Best Use of Claude Managed Agents prize at the Built with Opus 4.7 hackathon. Both have on-the-floor industrial experience. Anthropic's June 15, 2026 article on the winners records what each contributed and what each intended to do afterward.

| | Idriss Benguezzou | Adam Hnaien |
|---|---|---|
| Background | French industrial-software engineer with a Master's in data/AI | Self-taught engineering student experienced with Claude Code and multi-agent workflows |
| Work done by hand | Threshold evaluation, KB (knowledge base) schema, anomaly detection | UX, visual language, ARIA's constellation concept |
| Plan at publication | Bring ARIA's agent architecture, KB schema and signal pipeline into his own industrial IoT platform | Continue exploring opportunities in industrial agentic AI |
| Intended use of credits | More building and experimentation | Continue building and experimenting with the API credits |

Their comments on the build covered different ground. Hnaien spoke about infrastructure. Without Claude Managed Agents, he said, the team would have used the week to build what Anthropic already hosts, namely a sandboxed Python environment, secure execution, session persistence and MCP (Model Context Protocol) dispatching. The week went into the product around that infrastructure instead.

Benguezzou spoke about process, and his recommendation stands as the project's advice to other builders: "Let Claude audit." Before starting on the next thing, he said, a builder should ask Claude to find whether anything is wrong with what has already been built. He described that loop as "underrated."